**Finding the size and hash of a file in a claude.ai project**

A Claude Enterprise reviewer who wants an uploaded project file's size or MD5 value can read `size_bytes` and `md5` from its Compliance API attachment entry, as in this `project_file` example:

```json
{
  "id": "claude_file_01UaT9wBcDfGhJkLmNpQrSv7",
  "created_at": "2026-04-10T08:09:10Z",
  "filename": "dashboard_mockup_v1.pdf",
  "mime_type": "application/pdf",
  "size_bytes": 482133,
  "md5": "56367e4d2705cc9c025ad07424e944f0",
  "type": "project_file"
}
```

Anthropic's example of a plain-text `project_doc` entry has only the other five fields: `id`, `created_at`, `filename`, `mime_type`, and `type`. Entries of both kinds sit in the `data` array, alongside `has_more` and `next_page`, in the response from List project attachments.